Every five minutes, a cron job at a wine importer checks on background tasks. One task is an agent writing tasting-note catalogs that must pass a checklist, and the developer doesn't want to add a streaming listener just for it.

Polling works here. In Claude Managed Agents (beta, header `managed-agents-2026-04-01`), an outcome is a target result that a grader scores against a rubric. Its status is available in two ways: listen on the event stream for `span.outcome_evaluation_end`, or request `GET /v1/sessions/{session_id}` and read the `result` of each entry in the `outcome_evaluations` array. The cron job can take the second route in Python:

```python
session = client.beta.sessions.retrieve(session.id)

for outcome in session.outcome_evaluations:
    print(outcome.outcome_id, outcome.result)
```

A passing catalog shows `satisfied`. Until an evaluation completes, the value is `pending`, `running` or `evaluating`.